**Remote Control dropped after `/resume` or `/teleport`**

You switch to another conversation in Claude Code with `/resume` or `/teleport`, and your phone or browser loses its Remote Control connection. This happens on purpose when the session that was connected has a share link, and also when Claude Code is unable to verify whether one exists. Anyone with that link would otherwise be able to view the conversation you just opened. Running `/remote-control` in the terminal connects the conversation that is now open. The behavior comes from the share link check, available in Claude Code v2.1.324 or later.